Renewal failed, or the 401 came back: each outcome has its own next move for a Ruby app that uses an `ant` CLI sign-in with the `anthropic` gem, through at least version 2.22.0. A failing `ant models list` calls for a fresh sign-in with `ant auth login`. Errors that persist beyond that suggest the CLI may be using one folder while the gem reads another. The variable to inspect for such a mismatch is `XDG_CONFIG_HOME`.